Designing a GraphQL layer over Claude adoption data, a developer at a record label lists the types to expose: chat, Cowork, Claude Code. A colleague mentions that staff now get Cowork's features right inside claude.ai chat and asks which type holds that activity.

It needs a type of its own. The experience is Chat and Cowork unified, and the Claude Enterprise Analytics API reports most of its activity under the product value `chat_cowork_unified`, not `chat` or `cowork`. In user activity and in skill, connector, and plugin usage, it appears in the `chat_cowork_unified_metrics` object. In activity summaries, three fields count it:

- `chat_cowork_unified_daily_active_user_count`
- `chat_cowork_unified_weekly_active_user_count`
- `chat_cowork_unified_monthly_active_user_count`

The schema should mark these as optional, because deployments that do not offer Chat and Cowork unified leave its fields out of the response. Some activity, such as voice mode, can still be reported under chat or Cowork.